Playing a pre-recorded clip into a session, showing computer-generated graphics, applying filters or effects to video, and running a virtual camera with custom content all rest on one capability: putting an application's own frames into a Zoom Video SDK session. These four purposes are the ones given for raw video injection in "Send Raw Video", the Windows C++ example that ships with the Zoom plugin in Anthropic's knowledge-work-plugins GitHub repository.